**Q: In most APIs I've used, an empty page means I'm done. The Claude Tag API just sent zero channels plus a cursor. Bug?**

That's expected behavior. When you list Slack channels through the Claude Tag API, a page may contain fewer items than `limit`, including none at all, while `next_page` still points to more results. The item count tells you nothing about whether you've reached the end.

Use the cursor as your only stop condition. If `next_page` has a value, send it unchanged as `page` and fetch again. Finish only when the JSON shows `"next_page": null`. A loop that exits on a short or empty page can miss channels. The API is in beta for Claude Enterprise organizations.